# Two AWS names, two different dates

Tomás runs cloud operations for an online bookseller. He has heard that the model behind the shop's product summaries goes away in January, but a vendor told him May. His team calls Claude Opus 4.5 through Amazon Bedrock, and he needs to know which month applies.

According to Anthropic's November 23, 2026 deprecation notice, AWS lists May 23, 2027 as the retirement date for Claude Opus 4.5 on Amazon Bedrock. That is later than January 22, 2027, the date on which Opus 4.5 retires on the Claude API. The difference exists because Amazon Bedrock sets its own schedule.

Tomás should confirm which service his code uses, since Claude Platform on AWS is a separate entry with the January 22, 2027 date. For Bedrock, the date listed by AWS is May 23, 2027, and requests to Opus 4.5 there fail after retirement.